# Timeline of a `recording.completed` Webhook

This sequence traces one Zoom event through the Express.js webhook server example in the Zoom plugin of Anthropic's knowledge-work-plugins repository.

**1. The request arrives.** Zoom posts JSON to the endpoint. The example says the endpoint should always respond with HTTP 200 within 3 seconds.

**2. The headers are read.** To confirm that the request actually comes from Zoom, `verifySignature` extracts `x-zm-signature` and `x-zm-request-timestamp`. If either one is absent, it returns false.

**3. The signature is recomputed.** The function assembles a message in the form `v0:{timestamp}:{body}`:

```javascript
const message = `v0:${timestamp}:${JSON.stringify(req.body)}`;
```

It hashes that string with HMAC-SHA256, using the webhook secret as the key and hex as the output, puts `v0=` in front, and checks whether the result equals the `x-zm-signature` value.

**4. The event is routed.** The switch statement in `handleEvent` recognizes `meeting.created`, `meeting.started`, `meeting.ended`, `meeting.participant_joined` and `recording.completed`, and logs other events as unhandled. This one goes to `handleRecordingCompleted`.

**5. The files are listed.** The handler takes `recording_files` from `payload.object` and loops over the array:

```javascript
function handleRecordingCompleted(payload) {
  const { id, uuid, topic, recording_files } = payload.object;
  console.log(`Recording ready: ${topic}`);

  // Download recordings (see recording-pipeline.md)
  recording_files.forEach(file => {
    console.log(`- ${file.file_type}: ${file.download_url}`);
    // downloadRecording(file.download_url, file.id);
  });
}
```

Each file offers a `file_type`, a `download_url` and an `id`. Downloading is covered in recording-pipeline.md.

**6. The response goes out.** The route finishes with `res.status(200).send()`.